**No pause for the user, no paraphrase of the latest turns**

A support chat might need two things from summarization: the customer can keep talking while the summary is produced, and the most recent exchanges stay verbatim. On-demand compaction, a Claude API beta that uses the `compact-2026-09-04` header, has a variant for each need, and combining them is supported. Verbatim final turns come from compaction that keeps recent turns. An uninterrupted conversation comes from compaction in the background. If the chat also returns thinking blocks in its requests, consult "Compaction and preserved thinking" for either approach.